**`group_by[]` on List User Activity**

`group_by[]` on the Claude API's List User Activity endpoint (Claude Enterprise plan) supports one dimension, `rbac_group_id`, and an unsupported dimension returns 400. Rows are already per member, so this grouping aggregates them per RBAC (role-based access control) group. Grouped rows carry the dimension value as an additional field and paginate through `next_page`. A user counts toward every group they held at any point during each covered UTC day, so grouped rows are not an exclusive partition and can sum above org-level totals.

```http
GET /v1/organizations/analytics/users?group_by[]=rbac_group_id
```